**Q: Once transcripts start arriving, what does the Zoom Linux AI assistant example actually do with them, both during the call and afterward?**

During the call, the AI Meeting Assistant pattern in the Zoom plugin's Meeting SDK Linux guide appends each line to a running meeting context in "speaker: text" form. Every 30 seconds it asks the AI client to analyze that context for three things and keeps the results as insights:

```cpp
meeting_context += speaker + ": " + text + "\n";

if (should_analyze()) {
    std::string analysis = ai_client.analyze(meeting_context, {
        "extract_action_items",
        "detect_decisions",
        "identify_blockers"
    });
    meeting_insights.push_back(analysis);
}
```

When the meeting ends, `onMeetingEnded()` calls `ai_client.summarize(meeting_context, meeting_insights)`, stores the summary with `save_to_database(meeting_id, summary)`, and mails it with `send_email_summary(participants, summary)`.